**Pause project and a message in flight to a thread**

**Pause project** (a Cowork project's settings, under **Advanced**) can interrupt Claude in the project's chat just as it is writing to a thread. In that case, Claude learns after **Resume** that its message didn't arrive, and it can send the message again. Pausing and threads are both available when the organization deploys Claude Desktop with its own model provider and has turned on the project coordinator.